# Worked example: a debugging session with a Zoom Video SDK Flutter app

Suppose that a developer is testing a Flutter app built on the Zoom Video SDK and is following the Flutter troubleshooting guide in Zoom's partner-built Claude plugin. She has just added the Zoom Video SDK Android dependencies to the host app module to fix the compile error `ZoomVideoSDKDelegate not found`.

The guide's fix ends with a rebuild, so she runs its three commands:

```bash
flutter clean
flutter pub get
flutter build apk --debug
```

The build passes, and she plugs in her phone. She runs `adb devices`, the device-listing command of ADB (Android Debug Bridge), and the list is empty. For that symptom the guide prescribes verifying that USB or Wireless debugging is enabled and that the phone trusts the host, which is her computer. USB debugging turns out to be off. She enables it, has the phone trust the host, and the device appears.

On the phone, the app reports that SDK initialization failed. Following the guide's initialization checks, she confirms that `domain: "zoom.us"` is used in `InitConfig`. She then catches `PlatformException` from `initSdk`, the initialization call, and logs its `code`, `message` and `details`.

No exception is logged in this run, and the failure notice on her screen actually contains success text. The guide describes this case as contradictory status, with success text treated as failure as its example. Its remedy is to normalize success checks against both the SDK constants and the returned success strings, so she changes her check to account for both forms.